**Just getting started here. When I install something from skills.sh, I get my own copy that I'm free to change, correct?**

Correct. Each time you install a skill from skills.sh, the agent-skill registry built by Vercel's Chief of Software Andrew Qu, you get a local copy, and you can edit it to fit your codebase. Qu told Anthropic he has watched people do exactly that, and he described it as the intent from the start: "you download knowledge that's good by default, and over time it evolves to fit your needs better than the defaults would." In his design, the installed version is a starting point, and your edits gradually adapt it to the way your own project works.